**Q: I upload our timesheets as a file. My understanding is that Anthropic's Small Business plugin has Claude ask me about lunch breaks instead of deducting them automatically. Is that right?**

That's right. The plugin's payroll-prep skill warns that breaks can be deducted twice or not at all, since an uploaded sheet doesn't show whether lunch is already netted out. The error adds up: half an hour a day across five people for two weeks is 25 hours. Assuming the hours are gross and subtracting 30 minutes a day is the listed mistake. Claude is told to ask once, "Does this sheet already take out lunch, or should I?", then apply the answer consistently and say in the run sheet which way it went.